Getting a date and a total out of raw text in Python starts with declaring those fields and ends with reading one attribute of the response. Between the two, a single call to Claude sends the field definitions and the text:

```python
import anthropic
from pydantic import BaseModel


class Receipt(BaseModel):
    date: str
    total_amount: float


client = anthropic.Anthropic()
text = "Date: 2024-01-15\nTotal: $500.00"
response = client.messages.parse(
    model="claude-opus-5-6",
    max_tokens=4096,
    output_format=Receipt,
    messages=[{"role": "user", "content": f"Extract the date and total from: {text}"}],
)
result = response.parsed_output
```

The declaration is a Pydantic model, the call is `client.messages.parse()`, and the attribute is `parsed_output`. Together they are the Anthropic Python SDK's way of extracting data with structured outputs.